Most of Kenji's day as a molecular biology technician goes to reading papers, interpreting figures, searching databases and checking sequences. He wants to know whether any public test of AI models resembles that routine.

LAB-Bench does. The Claude Academy course AI Fluency for Scientists (beta) lists it among four science benchmarks, which are standard tests given identically to every model. LAB-Bench tests everyday biology research tasks. It contains over 2,400 multiple-choice questions, and answering them requires reading papers and figures, looking things up in databases, and working with DNA and protein sequences.

Those requirements overlap closely with Kenji's list, so a LAB-Bench score is relevant to him. The score speaks only to what LAB-Bench tests, so it does not cover his other duties.